Sofia has finished a hosted server that gives Claude access to a library catalog. Her automated tests pass, and she has called each endpoint from a script, so she considers it ready to publish. She has never actually used it from a Claude conversation.

That last step is expected before a submission to Claude's Connectors Directory. The author should add the remote MCP server to Claude as a custom connector and then call each of its tools from a conversation. For Sofia, this means connecting the server and chatting with Claude until the search tool, the availability tool and every other tool has been exercised.

The developer portal at claude.ai/directory/manage checks on this. Its **Test & launch** step asks the author to confirm that the server was tested in Claude, so Sofia should do the testing before she opens the portal.